The logs of a book-rights tracker showed 15 chunk requests for a 300,000-character publishing agreement, more than its developer expected. She had read the 20000 in the splitting helper as a token count.

It is a character count. In Anthropic's Python example of meta-summarization with the Claude API, where a long document is split, summarized piece by piece and merged, the helper slices the string directly:

```python
def chunk_text(text, chunk_size=20000):
    return [text[i : i + chunk_size] for i in range(0, len(text), chunk_size)]
```

Both `len(text)` and the slice work on characters, so the default `chunk_size` of 20000 yields pieces of 20,000 characters, with the remainder in the last piece. For scale, Anthropic's sample sublease request used about 1 token per 2.8 characters on Claude Opus 5.5 and Claude Haiku 5.5. A different piece length is also given in characters, as in `chunk_text(text, chunk_size=30000)`.